An in-house employment lawyer has finished a privileged memo on a workplace complaint. The people team, two executives and an outside firm all need to hear about the outcome, but some of them should not see everything the memo contains.

The `investigation-summary` skill in the Employment Counsel plugin (`employment-legal`), part of Anthropic's claude-for-legal GitHub repository, is built for this moment. It drafts a stripped-down summary from the privileged investigation memo, shaped for one audience at a time: HR, leadership or outside counsel. Its description says to use it "when an investigation memo needs to be communicated to an audience that should not see the full privileged work product."

The lawyer runs it with the matter name and the audience. Like every output of the plugin, the result is a draft for attorney review and not a legal conclusion.